A procurement analyst at a university has three software quotes to assess this week. She needs to know how each price compares with what the market pays, and she wants to see which parts of a Claude plugin deal with that job.

Tropic, listed in the Claude marketplace, has four tools for Claude that are named for price benchmarking, meaning the comparison of a buyer's price against other transactions:

```
run_price_benchmark
list_price_benchmarks
get_price_benchmark
create_manual_benchmark_request
```

The names share the word "benchmark" and differ in their verbs: run, list, get and create. These four are among the 14 tools on the listing, and they match its main claim, since Tropic says a user who connects it to Claude can benchmark pricing against $18B+ in verified technology transactions. The analyst would connect it with "Add to Claude".